**Q: I'm about to submit a patch to anthropic-sdk-ruby. My contribution would be MIT licensed, wouldn't it?**

No. CONTRIBUTING.md in anthropics/anthropic-sdk-ruby states that by contributing to the repository, you agree that your contributions are licensed under the Apache License, Version 2.0, and it refers to the `LICENSE` file. The README of the Anthropic SDK for Ruby says the project itself is licensed under the Apache License, Version 2.0 too. MIT applies to older material: versions released before the change from the MIT License, and third-party contributions merged before that change, remain under the MIT License, covered in `LICENSE-MIT`.